**Can't find my interrupt by ID in the session log**

*Debugging a Claude Managed Agents session. My `user.interrupt` shows a blank ID. How do I pin it down?*

Blank IDs on interrupt events can happen in the current implementation, so an ID lookup isn't dependable for them. Use the event's `processed_at` timestamp instead, together with the IDs of the events around it. Those two clues place the interrupt in the sequence.

One case has nothing to locate at all. If the session was created with a budget and was paused at that spending cap when you sent the interrupt, the platform never persisted the event. No timestamp search will turn it up, because no record exists.